**Q: Which Python and Pydantic versions does the anthropic-sdk-python test script cover?**

In the anthropic-sdk-python repository, the home of Anthropic's Python SDK, `./scripts/test` runs the suite three times. Under Pydantic v2 it runs on both the oldest and the newest supported Python. Under Pydantic v1 it runs on the oldest Python only, because Pydantic v1 doesn't support the newest one.

The newest Python gets one extra job: the script also runs the MCP tests there against `mcp>=2`.

When you want results for a single Python version instead of the whole matrix, set the `UV_PYTHON` environment variable before running the script.